If saved memories appear in a Claude Agent SDK agent's system prompt although user, project, and local settings were disabled with `settingSources: []` (Python: `setting_sources=[]`), they come from `~/.claude/projects/<project>/memory/`. The SDK loads that folder when a session starts, independently of the setting sources. The feature is auto memory, and either `CLAUDE_CODE_DISABLE_AUTO_MEMORY=1` in `env` or `autoMemoryEnabled: false` in settings switches it off.